**Q: We use Claude Models on Google Cloud, the Anthropic managed offering. Can our TypeScript Agent SDK sessions get fast mode there, and does it cost the same?**

Fast mode arrived there in version 0.3.352 of the Claude Agent SDK for TypeScript. That release added fast mode on Claude Models on Google Cloud (Anthropic managed): a session that passes `fastMode` in its `settings` runs fast. Those sessions are charged at the fast mode price, so check any existing configuration that already includes `fastMode`.

Fable carries an extra condition. On Fable, a session runs fast only if it starts or resumes on Fable.